**Q: Experienced front-end dev here. My understanding is that the Design plugin's handoff spec goes beyond measurements and also covers states and edge cases. True?**

True. In the Design plugin from anthropics/knowledge-work-plugins, the `/handoff` command generates a developer handoff spec:

```
/handoff
```

Share a Figma link and the spec covers measurements, design tokens, component states, interaction notes and edge cases. A Figma link isn't the only way in, since `/handoff` also works standalone from a description or a screenshot of the design. The benefit of connecting the Figma MCP, the connector that links the plugin to Figma, is precision: it supplies exact measurements and tokens for the spec.